Upgrading an extraction service from Claude Opus 4.5 to Claude Opus 5.6 raises the question of whether replies and tool arguments can still be held to a JSON schema. They can, on both models. The same is true of Opus 4.6, 4.7, 4.8, 5 and 5.5. The Claude API capability involved is structured outputs, made up of JSON outputs (`output_config.format`) and strict tool use (`strict: true`).